**Long-lived CI host for `claude -p`**

A long-lived CI host is a persistent machine where someone has run `claude auth login` interactively. It is the place to run `claude -p` when CI needs to create Claude Code cloud sessions, such as in a self-hosted environment (public beta on Team and Enterprise plans). It takes the place of ephemeral CI runners, which have no long-lived token for creating sessions. A team that needs a machine-identity path not bound to a human account should contact its Anthropic account team.